The extra pass in a measured latency search is for close calls on quality. The search weighs latency changes to a Claude API workload on an eval, and a pass runs configurations (combinations of model, effort and thinking) over the same tasks. When a configuration's point estimate falls within the noise of the quality bar, whether slightly above or slightly below, it receives another pass before being called a pass or a fail. If the estimate remains inside the noise afterward, the report lists the configuration as undecided.